Claude for Education, the university-sponsored Claude plan, includes an enhanced context window. The context window is the amount of material that Claude has room for in a conversation, and the enhanced one accepts hundreds of pages of uploaded text. Students use it to analyze lengthy academic papers, research documents and datasets. The plan also supports file uploads in several document types, including PDF, DOCX, CSV, TXT, HTML and more. A university may have customized certain features of the account.